**Q: My understanding was that a thinking block dropped after a model switch is free, but one dropped because I edited history is charged. Right?**

Only the first half. On the Claude Messages API, a block that appears as `thinking_dropped` in `input_transformations` (the response array you get with the beta header `thinking-binding-controls-2026-08-01`) was removed, and it is not billed whichever reason is attached:

- `prefix_binding_mismatch`: your history changed.
- `model_binding_mismatch`: the current model cannot read the block.
- `organization_binding_mismatch`: another account sent the block.

What an edit costs you is the reasoning after the edit point. The billed case is a different entry type, `thinking_mismatch_allowed`, possible on Claude Fable 5.1 with `prefix_mismatch_behavior` unset, where the failing block still reaches the model.